A procurement analyst at a logistics company is preparing a vendor briefing. Her engineering team is interested in using Claude through Amazon Bedrock, and her manager has asked for a paragraph on how Amazon and Anthropic are connected as companies.

The Claude Help Center is a reasonable first stop. Its Amazon Bedrock collection includes an article titled "How do I learn more about Amazon and Anthropic's strategic collaboration?", dated March 16, 2026. The title confirms that the two companies have a strategic collaboration, but the article does not describe it. The body is a single sentence that links to a press release.

For her briefing, the analyst should open that article, follow the press release link, and take the details of the Amazon and Anthropic collaboration from the release itself.